**Q: All I know is that I want to do something important in cell engineering, and I'm stuck. Does the Bio-Research plugin address that kind of block?**

Your situation closely matches the trap "Too Few Fixed Parameters" in the scientific-problem-selection skill of Anthropic's Bio-Research plugin. Its example is the vague goal "I want to do impactful work in cell engineering," which it says leads to paralysis. The resolution rests on the principle that "Constraints engender creativity." The skill advises fixing one parameter at a time and letting creativity flow from there. Its self-check is whether you have at least one concrete constraint to work with.